**Choosing how to display video with the Zoom Video SDK for Windows**

An app built on the Zoom Video SDK for Windows can either let the SDK draw video into its window or receive the frames itself. Letting the SDK render to the app's window handle, the HWND, is what the Zoom plugin's `video-sdk/windows` skill recommends, and that option is the Canvas API. Receiving raw frames in YUV format is labeled advanced by the same skill, and that option is called the Raw Data Pipe.